**While browsing the attributes for Claude Tag Slack workspaces in the Anthropic Terraform provider, I noticed a level called `slack_grid_channel`. What do I get out of it?**

In the `anthropic_beta_claude_tag_slack_workspaces` data source, `slack_grid_channel` is one of the settings levels that `sources` can name as the origin of a setting. It holds a read-only `slack` attribute with Slack's own identifiers for the channel under another workspace.

At `items.sources.enabled.slack_grid_channel.slack` there are two Strings. The first, `channel_id`, is Slack's identifier for the channel and starts with `C` or `G`, such as `C0456EFGH`. The second, `workspace_id`, is Slack's identifier for the workspace the channel is in and starts with `T`, such as `T0123ABCD`.